A user may ask, "is the new version actually better?" Human review of test outputs is usually sufficient, and most users will need nothing more, but a more rigorous method exists for comparing two versions of a skill. Two outputs go to an independent agent that is not told which version produced which. The agent judges quality, and an analysis follows of why the winner won. Subagents are required, and the step is optional. Anthropic's skill-creator skill (claude-plugins-official repository) calls this blind comparison and documents it in `agents/comparator.md` and `agents/analyzer.md`.